Stopping an in-progress bulk job on Claude's Message Batches API happens in two stages. Right after the request to stop, the batch's `processing_status` reads `canceling`; only when the cancellation has been finalized does it read `ended`. All that the Python SDK needs in order to begin is the batch's `id`, passed to `client.messages.batches.cancel`.

```python
import anthropic

client = anthropic.Anthropic()

message_batch = client.messages.batches.cancel(
    "msgbatch_01HkcTjaV5uDC8jWR4ZsDV8d",
)
print(message_batch.processing_status)
```